**Q: What's actually inside Anthropic's computer use reference implementation?**

It has two main ingredients: a Docker container running Firefox, and code that can simulate keypresses and mouse movements. Together they form the computing environment that Claude's computer use needs, one able to programmatically execute the actions Claude requests. When Claude sends a tool use request, for example to click a button, type text or take a screenshot, the server executes that action in the containerized environment. Claude itself does not control the computer directly. You can get the reference implementation from the Anthropic quickstarts repository on GitHub.